The name `wait` identifies the wait tool of async tools on the Claude Messages API only together with its type, `wait_20261101`. That tool lets Claude Opus 4.8 and newer models pause until a slow call's result arrives. A custom tool that you define and happen to call `wait` is not accepted in its place. The two also can't appear side by side in `tools`. Pick a different name for the custom one and declare the real entry:

```json
{ "type": "wait_20261101", "name": "wait" }
```